**For logging purposes, which fields can I pull out of events on a Managed Agents SSE stream?**

Each server-sent event (SSE) from a Claude Managed Agents session (beta header `managed-agents-2026-04-01`) has two lines. The `event:` line names the event type. The `data:` line holds JSON with `type`, an `id` that starts with `sevt_`, and `processed_at`, so those three make good log columns. Some types add fields: `content` on `agent.message`, and `stop_reason` on `session.status_idle`. A typical run on `/v1/sessions/$SESSION_ID/events/stream` goes from running, to a message, to idle:

```
event: session.status_running
data: {"type":"session.status_running","id":"sevt_...","processed_at":"..."}

event: agent.message
data: {"type":"agent.message","id":"sevt_...","content":[{"type":"text","text":"I'll review..."}],"processed_at":"..."}

event: session.status_idle
data: {"type":"session.status_idle","id":"sevt_...","stop_reason":{"type":"end_turn"},"processed_at":"..."}
```